**Q: My next hill-climbing patch edits a file that's on the `harness_paths` list. Can I still queue the round and go to lunch?**

Not yet. `harness_paths` is a list in `_state.json`, the state file for an eval hill-climbing loop on a Claude app, and the paths on it are guarded. Once a patch touches any of them, the next run stops for `--approve-harness`.

A round like that should therefore not be left to run unattended. The diff has to be shown to the user, and the loop waits for their OK before going on. Since you are the one approving, read the diff and give your OK before you leave.